`http://127.0.0.1:8400` is the local address of the self-hosted Claude Managed Agents server in the Docker Compose stack for development. As the value of `ANTHROPIC_BASE_URL`, it belongs only in the terminal that runs the `ant` CLI. If `docker compose up` runs in that terminal, Compose hands the variable to the server, which then directs its Claude API calls to itself, and every turn fails. The fix is to start the stack again from a terminal where the variable isn't set:

```bash
docker compose up -d
```